The `/webhook` handler in the Zoom plugin's basic webhook server example (Anthropic's knowledge-work-plugins repository) works in a fixed order. It first answers CRC (Challenge-Response Check) validation, before checking any signature. Every other event must pass signature verification or receive a 401 "Unauthorized". A verified event goes to `handleEvent(event, payload)`, and the handler then responds with status 200.

```javascript
if (event === 'endpoint.url_validation') {
  return handleCRC(req, res);
}

if (!verifySignature(req)) {
  console.error('Invalid signature');
  return res.status(401).send('Unauthorized');
}

handleEvent(event, payload);

res.status(200).send();
```